Where HIPAA eligibility is required, letting Claude continue a conversation while a tool call stays open is not an option on the Messages API. That behavior depends on answering the call with a `tool_result` block whose `status` is `"running"` and on declaring the wait tool, which Claude calls when it has nothing to do until a result arrives. Claude Platform marks `/v1/messages` requests with the wait tool or with running results as not HIPAA eligible. The feature in question is called async tools.